**Q: If I apply a dark scene from Theme examples, the Claude Code desktop window always switches to dark mode to match, doesn't it?**

Not always. Whether the window follows a theme's kind is up to the app and depends on its version. Each theme in Anthropic's Theme examples plugin is made for either a light or a dark window, and the theme card, the list and the answer to applying one all say which. Where the window keeps your own setting, you have two options: pick a theme made for that kind of window, or change the setting under Settings, General, Appearance. Eight of the twenty themes come in both kinds, and each of those names its twin.